An in-house lawyer at a logistics company hears that the operations team wants outside help on a routing project next quarter. Operations calls the person "a contractor," but nobody has checked whether the planned setup supports that label.

The worker-classification skill, part of the employment-legal plugin in Anthropic's claude-for-legal GitHub repository, is built for this question. It classifies a proposed worker engagement as employee, independent contractor (IC), temp or vendor by running the tests that apply in the relevant jurisdiction. It then flags misclassification gaps, meaning places where the intended arrangement differs from what the facts actually support.

The lawyer should run it now, before any work begins, because the skill is for prospective use only. For a relationship that already exists, it directs the user to consult counsel. Like every output of the plugin, the result is a draft for attorney review, not a legal conclusion.